**Anthropic SDK for Rust 0.3.0: Workspace, error and reporting changes**

Version 0.3.0 of the Anthropic SDK for Rust, dated 2026-12-18, added `none` to the Workspace `safeguards_storage` values for zero data retention. It introduced the `schema_compilation_rate_limit_exceeded` error code and put Claude Science into the product filter of the usage and cost reports. User analytics gained connector file upload and download counts. The release also removed five webhook events that were never sent.